CLAUDE.md, the team context file Claude Code reads at the start of every session, is measured with two indicators. The leading indicator is how often Claude repeats a mistake that the file should have caught, and the corrections or changes made to the file should be tracked in Git history. The lagging indicator is the time to first merged pull request (PR) for a new member of the team, taken from PR history.